**Q: New to publishing MCP servers here. The MCP Registry takes down "illegal content", but what does that cover? Would a hacking tool count?**

Yes, a hacking tool counts. Under the moderation policy of the official Model Context Protocol (MCP) Registry at `registry.modelcontextprotocol.io`, illegal content includes obscene content, copyright violations and hacking tools, and a server containing any of them is subject to removal. Obscene content is treated differently from adult content: the registry will not remove a server just because it provides or contains adult content. Active moderation on the registry is limited, so a server with illegal content may still be listed because it has not yet been removed.